**Worked Example: Resolving Sonnet and Haiku Requests**

A developer is configuring several jobs on the Claude API, and teammates have described the models they want in everyday words. Each description has to become an exact model ID.

*"Use the latest sonnet."* Any attribute phrasing about Sonnet, whether latest, newest or cheapest, resolves to Claude Sonnet 5.6. The ID is `claude-sonnet-5-6`, the same one that a bare "sonnet", "sonnet 5.6" or "balanced" would produce.

*"Keep this job on Sonnet 5."* Here a version is named, so the default does not apply. Claude Sonnet 5 is `claude-sonnet-5`. Had the teammate said Sonnet 5.5, the ID would be `claude-sonnet-5-5`, and Sonnet 4.6 would be `claude-sonnet-4-6`.

*"We used Sonnet 3.7 before."* Claude Sonnet 3.7 is retired, as are Sonnet 3.5 and Sonnet 4 (4.0). Sonnet 4.5 is also gone from Anthropic-operated platforms. The developer proposes `claude-sonnet-5-6`, which is the suggestion for every one of them.

*"The ticket router just needs to be fast."* The word "fast", like "cheap", maps to Claude Haiku 5.5, so the router gets `claude-haiku-5-5`. "Haiku", "newest haiku" and "latest haiku" would have ended at that ID too.

*"Leave the tagger on Haiku 4.5."* That previous-generation model is still served, and the entry reads `claude-haiku-4-5`. A request for Haiku 3.5 or Haiku 3 could not be met, since both are retired, and the developer would suggest `claude-haiku-5-5`.